A procurement analyst at a large manufacturer is handed a vendor name and asked for a two-line background before a meeting: who are these people, what do they sell, and has any big organization used it? The vendor is Cognition, a software startup based in North America and a customer of the Claude Platform. Cognition makes Devin, one of the first AI software engineers, which launched in early 2024. Anthropic's customer story on Cognition says the early move into AI software engineering drove explosive demand. It also names enterprises where Cognition has deployed its AI engineers, including Goldman Sachs, Mercedes-Benz, and the US Army. Those three names give the analyst a bank, a carmaker and a military branch to cite.